**I assumed a Claude Managed Agents session's files would be listed under the session URL, or with a session ID filter. What's the real request?**

The listing goes through the files endpoint, and the query parameter is named `scope_id`. You pass the session ID as its value: `GET https://api.anthropic.com/v1/files?scope_id=$SESSION_ID`. This is how you list files that the agent wrote to `/mnt/session/outputs/` during that session.

Three headers go with the request: `x-api-key`, `anthropic-version: 2026-10-21`, and the Managed Agents beta header `anthropic-beta: managed-agents-2026-04-01`. In cURL:

```bash
curl "https://api.anthropic.com/v1/files?scope_id=$SESSION_ID" \
  -H "x-api-key: $ANTHROPIC_API_KEY" \
  -H "anthropic-version: 2026-10-21" \
  -H "anthropic-beta: managed-agents-2026-04-01"
```

After listing, you download a file by its file ID from `/v1/files/$FILE_ID/content`.